**Writing Claude's reply to the console in a Java tool-use program**

Once a Java program holds the last message from Claude's tool loop, it prints the reply by visiting each `BetaContentBlock` and acting only where text is present:

```java
for (BetaContentBlock block : finalMessage.content()) {
    block.text().ifPresent(textBlock -> IO.println(textBlock.text()));
}
```

That `finalMessage` is the last item yielded by the beta tool runner, which the Anthropic Java SDK constructs through `client.beta().messages().toolRunner(...)`. The parameters come from `MessageCreateParams.builder()`, chained with `.model(Model.CLAUDE_OPUS_5_6)`, `.maxTokens(1024)`, `.addUserMessage(...)`, one `.addTool(...)` per tool such as `getWeather` and `calculateSum`, and `.build()`.